For a year, a concert promoter's connection from Claude to its venue database ran from a cloud region that nobody ever added to the organization's list of approved addresses. It worked anyway. Now an engineer is building the replacement in the same region and assumes the list can stay untouched.

The two installs use different credentials, and the Claude Enterprise IP allowlist treats them differently. The old install is a research preview MCP tunnel, and the allowlist doesn't limit where that tunnel's token works. The new install uses a connect token, the kind listed in the **Connect tokens** section of a tunnel's page, and the allowlist does apply to connect tokens.

So the new install needs an entry in the organization's IP allowlist. Checking this is one of the steps to finish before migrating from the research preview.